**What the Storage window frees, and its limits**

The **Storage** window of Claude Desktop on third-party (3P), version 3.6556.1 or later, lets users free up disk space that their own sessions use on the device. Pinned sessions are the exception, and the window doesn't free their space. Users can't undo the deletions that they make there. The window opens from **Settings > Desktop app** or with `/storage` in the message box in the Claude or Code tab.